Three prerequisites apply to offering zero data retention (ZDR) on Claude to end customers, meaning a company's customers:

- An organization for end-customer traffic. The company's own usage might need a separate organization.
- User profile IDs on requests for the end customers who are offered ZDR. On a cloud platform, the company checks what to link first.
- An admin who can accept the terms.

The terms can be obtained before the first two are fully set up.